**`.npmrc`, `bunfig.toml`, and `uv.toml` in a directory plugin**

A file that points a package manager at a registry, index, proxy, or other package source, such as `.npmrc`, `bunfig.toml`, or `uv.toml`, doesn't belong in a Claude plugin directory submission that fetches packages. The outcome depends on how the plugin fetches them. With a launcher like `bunx` or `uvx`, which downloads and runs a package, validation blocks. With a package install, the plugin waits for a reviewer under **Install may use a custom registry or package source**.